# Decision guide: what the Common Room call-prep skill does when information is missing

The call-prep skill in the Common Room plugin for Claude sets a fallback for each kind of gap.

**No attendee names were given.** Only the company name is required. If a `~~calendar` connector is available, Claude searches upcoming meetings with the company for attendees, time and agenda. If that yields no match, it asks: "Who will be on the call from [Company]? I can research each attendee to make your prep more useful."

**The user's company context is unknown.** Company context is what the user's company sells and who it sells to (its ICP). A plain lookup does not need it, so it is loaded only when fit, ICP or positioning is involved. When it is needed, the order is:

1. Read `Me.company` for name, domains and summary.
2. If that is empty, look the company up as an Organization.
3. Then search the web.
4. If neither helps, ask the user, once per session.

**Common Room returns little.** Sparse data means few properties, no activity, or a null `sparkSummary`. Claude shows only what was returned plus any web findings, lists what is missing, and says what it can look up next. It does not fill out the template.

**One section has nothing behind it.** The section is dropped, whether it is Company Snapshot, Attendee Profiles, Signal Highlights or another. Proposals, competitor comparisons, pricing, trial terms and objections that no tool call returned must never be invented.

**A finished call has no record.** With no connected transcript or call analysis, no call recording activity in Common Room and no seller notes, Claude asks the seller for notes.